An incoming support ticket raises three questions: what kind of issue it is, how high a priority it deserves and where it should be sent. Anthropic's Customer Support plugin answers them with a structured categorization, an assessment of priority and recommendations for routing. The input can be a ticket or a customer issue described in plain words, and the slash command that does this work is `/triage`.